A developer building an assistant for a real estate brokerage needs to know exactly which functions a contract-reading service will expose to her agent, so that she can plan around the names.

The Revalidata Contracts MCP (Model Context Protocol) server, listed in the Claude plugin marketplace as a contract deadline reader, offers eight tools:

```
prism_buy_credits
prism_get_account
prism_get_contract
prism_list_contracts
prism_review_contract
prism_send_feedback
prism_unlock_contract
prism_upcoming_deadlines
```

Every name begins with prism_, matching the prism-mcp ending of the marketplace address. Four of the names refer to contracts: prism_get_contract, prism_list_contracts, prism_review_contract and prism_unlock_contract. One, prism_upcoming_deadlines, refers to deadlines. The remaining three, prism_buy_credits, prism_get_account and prism_send_feedback, refer to credits, the account and feedback. Her agent would reach these tools on a remote server that uses OAuth sign-in.